Renata manages operations for a small logistics firm. A colleague mentioned a Claude add-on for thinking through who can keep critical work running, but could only remember that the name had something to do with a steward. Renata wants to find it and know who made it and what it contains.

The add-on is What If the Steward Built This, a plugin listed in the Claude marketplace on claude.com. Its author is Lex from SigmaStudioz. The plugin includes one skill, named `what-if-the-steward-built-this`, so the skill's name matches the plugin's title written in lowercase with hyphens. The listing page has an "Add to Claude" button, and its "What's included" area shows that single skill.